**`ant messages create` against Bedrock's US regional endpoint**

`ant messages create` is the `ant` CLI command that sends a message to Claude, and it can go through Amazon Bedrock's `bedrock-runtime` endpoint. For the US regional endpoint, the `ANTHROPIC_BEDROCK_REGION` environment variable holds a region that the `us.` prefix covers, and `--model` takes a `us.` model ID. The `--max-tokens` and `--message` flags supply the token limit and the user turn:

```bash
ANTHROPIC_BEDROCK_REGION=us-west-2 ant messages create \
  --model us.anthropic.claude-opus-5-6 \
  --max-tokens 1024 \
  --message '{role: user, content: "Hello, world"}'
```